`ultracode` is a Boolean Claude Code setting that starts sessions with ultracode on when set to `true`. In ultracode, Claude plans a workflow for each substantive task instead of waiting for you to ask. Two conditions must hold: dynamic workflows are enabled for you, and your model supports `xhigh` effort. The key is valid in any settings file. It is unset by default, which leaves ultracode off.

```json
{
  "ultracode": true
}
```